A `refresh_token` in Linked billing (Claude Platform OAuth, beta) can't be fetched again: the only way to get another is to unlink the customer and have them link again. Like the `access_token`, it comes back just once, from the code exchange. Save both as secrets even if your requests bill through your service account and never use them, because using a separate credential for each customer depends on having these tokens.